**Clustering scATAC-seq cells on a PeakVI latent space**

To cluster single-cell ATAC data, a neighbor graph, UMAP and Leiden clusters can be built from the latent representation that PeakVI learns:

```python
adata.obsm["X_PeakVI"] = model.get_latent_representation()
sc.pp.neighbors(adata, use_rep="X_PeakVI")
sc.tl.umap(adata)
sc.tl.leiden(adata, resolution=resolution)
```

The `model` comes from three earlier calls on preprocessed data: `scvi.model.PEAKVI.setup_anndata(adata, batch_key=batch_key)`, then `scvi.model.PEAKVI(adata, n_latent=n_latent)`, then `model.train(max_epochs=200, early_stopping=True)`. This sequence follows preprocessing in a function that Anthropic's bio-research plugin includes in the PeakVI reference of its scvi-tools skill, `analyze_scatac`.